**Email Marketing & Pop Ups - Poptin**

"Email Marketing & Pop Ups - Poptin" is a plugin in the Claude marketplace, listed at claude.com/marketplace/plugins/poptin. Its listing describes it as a way to run email marketing campaigns and manage popups and forms with Poptin from inside Claude. The plugin covers both sides named in its title: email campaigns on one hand, and a Poptin account's popups and forms on the other.